**Which model handles background requests on a gateway**

Background requests from a Claude Code session behind a Claude apps gateway do not always run on the session's own model. The choice depends on what the gateway offers, following an improvement released on October 8, 2026 in Claude Code 2.1.295. The session's model serves as the fallback, used only when the gateway lacks the preferred model, and the preferred model is Haiku 4.5.